**Nobody can read all these agent events. How do I audit them?**

Our Claude Managed Agents sessions run long, and I've given up scrolling through the events by hand. How can I catch an agent doing more than it was allowed to?

**Answer:** Consider an offline reviewer. In Claude Managed Agents (beta), that is an optional job you run yourself, apart from the sessions under review. It waits until a session's events are written, has Claude read them, and flags behavior that goes beyond what you granted the agent. The approach exists for your exact problem: a long session produces more events than a person can read.

You don't need to design it from scratch. The security review recipe in the Claude Cookbook supplies a review prompt, setup steps, and working code: https://platform.claude.com/cookbook/managed-agents-cma-agent-security-review